Covered Models, the Claude models Anthropic designates for additional safeguards (such as Claude Fable 5.1 and Claude Mythos 5.1), have a 30-day minimum retention period by default. Prompts and model completions are kept for at least 30 days and are then deleted automatically. Two exceptions stop the deletion: the data is subject to a safety investigation, or Anthropic is legally required to maintain it.